**Recognizing a computer action call in the Claude API beta Messages types**

Code that handles computer actions from the Claude API's beta Messages interface can rely on one common structure. A block for such an action carries `type: "tool_use"` and `toolset_name: "computer"`, and its `name` tells which action is meant, for example `"double_click"`, `"hold_key"`, `"key"` or `"left_click_drag"`. The `input` object differs per action. The `id` string follows the pattern `^[a-zA-Z0-9_-]+$`, and `caller` may be absent. Types built this way include `BetaComputerHoldKeyToolUseBlock`, `BetaComputerKeyToolUseBlock`, `BetaComputerDoubleClickToolUseBlock` and `BetaComputerLeftClickDragToolUseBlock`.

```json
{
  "type": "tool_use",
  "id": "example-id-2",
  "input": { "text": "Down", "duration": 2 },
  "name": "hold_key",
  "toolset_name": "computer"
}
```